**Q: I found out `permissions.blockWritesOutsideWorkingDirectories` is why Claude lost its worktree tools. I deleted it from one settings file and they're still gone. What's the full fix?**

The key may be set in more than one place, and a restart is also required. To bring `EnterWorktree` and `ExitWorktree` back in Claude Code:

1. Run `/status` in the session to list the setting sources it loaded.
2. Remove `permissions.blockWritesOutsideWorkingDirectories` from every file that sets it.
3. Restart Claude Code.

One case calls for a different step. If the key comes from managed settings, ask your administrator whether the policy should change.